Most tasks in a workload may not need the most capable Claude model, while a few hard ones account for much of the bill. Running everything on a frontier model such as Claude Fable 5.2 means paying frontier rates for the easy majority as well. Claude Platform offers a way around that: apply frontier intelligence to the hard tail of tasks and let the remainder run without frontier rates. Designs built for this purpose are called multimodel strategies.